Hannah leads a small team and watches its spending closely. Her developers hold long planning conversations in Claude Code before any code is written, and after a November update she noticed that some of those sessions cost more than she expected.

One change worth checking concerns automatic compaction, the step in which Claude Code condenses a long conversation on its own. Claude Code 2.1.326, released November 16, 2026, changed automatic compaction in plan mode to use the model that is answering you. With the `opusplan` option, for example, that model can be Opus, so Opus performs the compaction too. The release warned that this can cost more. The change was about automatic compaction while in plan mode, so Hannah should look at which model her developers have answering during planning. They can run `/cost` in a session to see its cost.